**I assumed an audit ends in a verdict, something like a letter grade on how well the author built the thing. Is that what I hand back for a Claude Platform eval?**

No grade is called for. The report exists to surface things worth a second look. Whoever built the eval almost always has context that you lack as the auditor: a constraint, a deadline, or a deliberate trade-off. A choice that seems odd from outside may be justified by exactly that kind of context.

You can still run the checks strictly, against the eval's actual code, config and data. The difference lies in delivery: what reaches the author should read as observations and suggestions, and the decision stays with them.